Claude Fable 5.2 sits above Claude Opus 5.6 in the Claude API model lineup and is intended for the hardest long-running agentic and research tasks. Requests name it as `claude-fable-5-2`. Its pricing is 2x that of Claude Opus 5.6, which remains the recommended default for most work. Claude Fable 5.2 requires 30-day data retention, and only organizations that qualify can use it with zero data retention (ZDR) instead.